Before a budget meeting, a museum shop manager named Yusuf wants to know how much of all revenue each item brings in, and also how much of its own category, such as books or prints, it accounts for. He wants the shares next to the item rows rather than in a separate summary.

A window sum supplies the denominator on every row. The `sql-queries` skill in Anthropic's data plugin gives this percent-of-total pattern:

```sql
revenue / SUM(revenue) OVER () as pct_of_total
revenue / SUM(revenue) OVER (PARTITION BY category) as pct_of_category
```

With an empty `OVER ()`, the sum covers every row, so the result is the item's share of the overall total. Adding `PARTITION BY category` limits the sum to rows in the same category, which yields the share within that category. Neither expression multiplies by 100, so Yusuf gets fractions.